Someone whose Claude Console organization was already granted self-hosted Claude Managed Agents needs to sign in to the Claude Console and switch to that organization. Someone with no such organization has a different first step, which is to ask for access. The contact for that request is the Anthropic account team, which is where access to the self-hosted server is requested.